A freelance developer builds spending dashboards for two clients. One is a bank on Claude Enterprise, and the other is a startup with a Claude Console organization. Both want costs split by team.

They need different breakdowns. In the Usage and Cost Analytics API, grouping by claude.ai project and grouping by project tag (a label such as `cost_code` with a value such as `CC-4410`) are both in beta, under the beta header `analytics-usage-cost-2026-08-24`. Only Claude Enterprise organizations that have access to project tags can use them.

For the bank, the developer first confirms that access, then groups by `claude_project_id`, `tags.claude_project[cost_code]` or both. The request needs an Analytics API key with the `read:analytics` scope, and a parent organization's key can't report by project tag.

The startup cannot use these groupings. A Claude Console organization breaks down cost by workspace with the Usage and Cost Analytics API.